A teacher who writes vocabulary games, Oskar, asked Claude for one small JSON dictionary per athlete, each in its own `<athlete_name>` tag. His Python script reads only the first one, and the other four never reach his worksheet.

For several objects under repeated tags of the same name, the Claude Cookbook recipe "Prompting Claude for JSON mode" (March 3, 2024) parses each match in a list comprehension:

```python
import json
import re

def extract_between_tags(tag: str, string: str, strip: bool = False) -> list[str]:
    ext_list = re.findall(f"<{tag}>(.+?)</{tag}>", string, re.DOTALL)
    if strip:
        ext_list = [e.strip() for e in ext_list]
    return ext_list

athlete_name_dicts = [json.loads(d) for d in extract_between_tags("athlete_name", message)]
```

With `message` set to Claude's reply text, `json.loads` runs once per tagged block. The outcome is a list of dictionaries; in the recipe's run it held five, each with `first` and `last` word lists.